**Q: "Look for security issues" seems clear enough to me as an instruction for a review agent. Would plugin-dev's guidance accept it?**

It would not: that exact line is one of the vague examples in plugin-dev's system prompt design guide (`system-prompt-design.md` in the agent-development skill). The guide's rule is "Be specific, not vague", and it pairs three weak instructions with better ones:

```
✅ Check for SQL injection by examining all database queries for parameterization
❌ Look for security issues

✅ Provide file:line references for each finding
❌ Show where issues are

✅ Categorize as critical (security), major (bugs), or minor (style)
❌ Rate the severity of issues
```

The preferred versions name the problem to check and the method, the form a location should take, and the severity categories with what each one covers.